A math interventionist pulls small groups after each exit ticket, and she needs wrong answers that tell her different things. If every miss led to the same advice, she couldn't sort students. The cross-cutting checklist in Anthropic's `k12-check-for-understanding` skill sets requirements for exactly this.

Among the distractors, the wrong choices drawn from documented student errors, one must be a prerequisite gap and one an on-grade confusion. In the teacher guide, which routes each likely response to a next instructional step, no two rows may route alike. Every next step must also name a sub-skill, a representation, or a task type. Claude is instructed to meet all of these, so that each response on the check points her toward its own specific follow-up.